**Claude Duet keeps pinging me about vendor emails I don't care about. Is there any point telling it, or will it just forget?**

Telling it is worthwhile. Claude Duet (research preview) can save notes about your preferences, so it becomes more tuned to you over time. Keep adding your judgment as you work, both about the work itself and about how proactive it is being.

State the reason or context along with the preference, because that is what lets Claude Duet judge future cases rather than only the one in front of it. For your situation, you could write: "This could have waited until the morning brief. Vendor updates only matter to me when a date or a price changes." The second sentence gives it a test to apply to the next vendor email.